The values of the request headers registered on an Anthropic telemetry destination cannot be read back: they are write-only, and they are never returned. What a Terraform configuration can see is which headers are registered, by name. The Anthropic Terraform provider's `anthropic_telemetry_destinations` data source exposes those names as a list of strings in each item's `header_names` attribute.